A Claude Desktop user who sees a window titled **Some servers may need an update** or **An upcoming change for some servers** is looking at an early warning, and no feature has failed. The app announces a coming security change this way even to organizations that have no affected servers at all. Both titles belong to the **Details** window of the same notice, whose text reads "Claude may stop connecting to some older servers". Its follow-up steps are meant for Claude for Government and Claude Desktop on third-party (3P) deployments.